Commuters ask a Claude-powered bus-timetable assistant about connections, and its developer improves it in bursts: an edit here, a partial test there, notes when memory allows. After two weeks nobody can say which edit moved the score.

Eval hill-climbing gives that work a fixed shape. The app is measured against a fixed eval in repeated rounds, and every round passes through four stages in this order:

1. **Analyze**: work out the next change, usually through an analyzer subagent that reads train-split transcripts, and save the rationale to `vN/change.md`.
2. **Apply**: make the change in the codebase.
3. **Run**: launch the eval command in the background.
4. **Record**: write down the round's results.

The sequence analyze, apply, run, record repeats until the score stops moving or the budget runs out.